**Where the Zoom plugin inventories Scheduler endpoints**

A developer who needs the HTTP methods and paths of the Zoom Scheduler API can find them in a list that, by its own account, was generated from the `paths` object of Zoom API Hub's official OpenAPI document and mirrors that document. The list calls itself authoritative for Scheduler endpoints. It ships with the partner-built Zoom plugin for Claude, in the anthropics/knowledge-work-plugins repository on GitHub, inside the plugin's rest-api skill as `references/scheduler.md`.